**Recording a cost center on a new workspace**

When a provisioning script sets up a team in a Claude Console organization, it can label the team's workspace with values such as a team name or the cost center `4711`. Those labels travel with the workspace and show up each time it is read, so later scripts can use them. The Admin API calls them `tags`, and they are supplied at creation through `client.beta.organization.workspaces.create()` in the Anthropic Python SDK, version 1.1.0 or later, on a client authenticated as an organization admin. `TEAM` below is the workspace name.

```python
workspace = client.beta.organization.workspaces.create(
    name=TEAM, tags={"team": "research", "cost-center": "4711"}
)
```